A researcher splits a long literature-processing job across helpers in Claude Code. He worries that a helper might decide to end the whole conversation partway through and leave the main session locked.

The tool that ends a session is EndConversation, and his helpers can't use it against the main session. Subagents, which Claude spawns with their own context window to handle a task, never receive the tool at all.

Background tasks are slightly different. A background task that shares the main conversation's tool list does see EndConversation in that list. Calling it from there, however, ends nothing. In neither case can delegated work close the researcher's session through this tool.